A curriculum coordinator has scanned a whole unit, a dozen textbook spreads, into one folder on her laptop. She has been attaching the scans one conversation at a time and wants Claude to have the unit on hand.

A Claude project keeps a unit's files and instructions together, and there are two ways to give it the scans. She can drag the files into the project. If she uses the desktop app, she can also point the project at the unit's folder, so that Claude reads the files from her computer. The folder option depends on the desktop app.

With the scans available and her standards and version rules written into project instructions, the same short prompt in Claude Cowork produces the deck and handouts for every page in the unit.